**Fitting a Zoom video frame to a GTK widget with Cairo**

Scaling a converted Zoom Video SDK frame to fill a GTK widget on Linux takes the widget's allocated width and height and divides them by the frame's dimensions for `cairo_scale`. The surface being scaled was made from the RGB buffer by `cairo_image_surface_create_for_data` with `CAIRO_FORMAT_RGB24` and `cairo_format_stride_for_width`, and it is destroyed once painting finishes. The Zoom plugin's guide `raw-data-vs-canvas.md` puts these steps in `GtkVideoRenderer::on_draw`.

```cpp
int widget_width = gtk_widget_get_allocated_width(widget);
int widget_height = gtk_widget_get_allocated_height(widget);

cairo_scale(cr, 
           (double)widget_width / width_,
           (double)widget_height / height_);

cairo_set_source_surface(cr, surface, 0, 0);
cairo_paint(cr);

cairo_surface_destroy(surface);
```